To find out which session a listed file was created in, a caller of the Claude API's beta Files API reads a small nested object in the file's metadata. Its `type` member is `"session"`, and its `id` member is a string identifying the scoping resource, for example the session ID. The object may be absent or null. In responses from `GET /v1/files` (List Files), it appears under the key `scope` and has the type `BetaFileScope`.